**Why would attaching groups to an invitation call for extra permissions? It looks like harmless labeling to me. (Claude Enterprise Admin API)**

Groups carry more than a label: they have roles attached, and assigning someone to a group can grant those roles' permissions. That is why a non-empty `rbac_group_ids` on `POST /v1/organizations/invites` requires the `write:rbac_groups` scope in addition to `write:members`. The field is optional, takes IDs prefixed with `rbac_group_`, and the assignment happens when the person accepts the invite. In Python:

```python
client = anthropic.Anthropic()

invite = client.organization.invites.create(
    email="newhire@example.com",
    role="user",
    rbac_group_ids=["rbac_group_01UvWxYzAbCdEfGhIjKlMn"],
)
```

Even with `role="user"`, this call needs both scopes because the list has an entry.